**Seeing what Claude remembers, and what that view leaves out (legacy memory)**

Working notes from Claude Duet won't show up when a user checks what Claude has saved to memory, and the way to remove them is to delete the Claude Duet data. The saved memory itself, for people on Claude's older, legacy memory experience, is reached by picking "Open" or "Manage" beside Claude's memory in Settings > Your Claude, or through Settings > Capabilities > "View and manage memory" in the older layout.